Four tools, `search_projects`, `create_thread`, `get_thread` and `continue_thread`, come with one plugin on the Claude marketplace. Three of these names end in `_thread`, while `search_projects` is the only one that refers to projects. The plugin providing this set links Claude to a Hex workspace so that users can get data insights directly in Claude, and it is listed under the name Hex.